The error `user_profile_not_billable` can appear in Linked billing (beta, Claude API), where a developer's app bills requests to a customer's Claude organization. Requests get it while the organization that they are billed to has no billing set up. One path to it starts with an account that belongs to no Claude Platform organization. The approval page offers that person **Set up Claude Platform**, which opens the Claude Console to create an organization and then returns to the approval. The new organization still needs billing before the error stops.